# Decision guide: reply, restart, new thread, or invite in Claude Tag

Claude Tag runs Claude in Slack, with each working thread bound to its own session. Four actions cover most situations.

**Reply in the same thread to continue earlier work.** The session's transcript, stored on Anthropic's side, holds everything Claude read and said in the thread. The session resumes from there whenever someone replies, provided the session is still kept. Deleting Slack messages is not a way to clear it, because deleted messages and deleted threads remain in the transcript.

**Send `@Claude !restart` for a new session in the same thread.** The old session is archived immediately, and the fresh one rereads the thread. Claude replaces a thread's session in two other cases. A session that gets stuck and fails is replaced when the thread's next message arrives. A session that was deleted, for instance by a retention policy or through the Compliance API, is replaced when someone mentions Claude in the thread.

**Start a new thread after an admin changes the configuration.** A thread already running isn't told about a connection, plugin, skill, repository grant, or custom instruction added after it began. A new thread starts from the current configuration of its scope, the level at which an admin applies access.

**Send `/invite @Claude` when Claude should participate in a channel.** Claude works only in channels it has been added to. Finding messages usually doesn't require an invite: workspace search, the same search any Slack user has, can find messages by keyword in public channels Claude hasn't joined. Two exceptions apply. Workspace search is unavailable in channels that include guests, and an admin can restrict search to channels Claude is in.